Creative writing student Malik has tried AI tools only a few times. He is curious whether they could help him study literary theory, but he worries about leaning on them for his own stories and has never decided where to draw the line.

One area of the self-reflection exercise in Claude Academy's AI Fluency for Students course, AI experience and goals, prompts that decision before he engages with AI. It asks what experience the student already has with AI tools, what concerns they have about using AI in their studies, what they hope AI can help them achieve academically, and what boundaries they want to set for AI use in their learning. Malik could set a boundary such as theory discussion yes, story drafting no. His answers inform a reusable personal learning context document, which he should share carefully, protecting his privacy and that of others.